**A permission mode missing from an SSH session in Claude Desktop**

Bypass permissions mode or Auto mode can be absent from the mode selector of a Claude Desktop SSH session even though the remote host's settings allow it. That happens when the managed settings in force on the local machine turn the mode off. The keys involved are `permissions.disableBypassPermissionsMode` for Bypass permissions mode and `disableAutoMode` for Auto mode, each with the value `"disable"`. Administrators who don't want users overriding these keys put them in managed settings.